An infrastructure engineer's remote Linux servers run everything from container images, with Claude Code baked in. His startup program has to use that built-in copy, and he worries that its version won't match what the desktop app expects.

Claude Desktop on 3P allows some room when a corporate launcher (the organization's program that starts Claude Code) on an SSH host has to run its own copy. It accepts the version that it passed and up to 30 patch releases after that one. Pre-release builds are rejected, as is any release that needs a newer Claude Desktop.

Only the passed version is accepted for a launcher on the device itself, on a device where `sshHostProgramsPreinstalled` is `true`, on one configured from the Enterprise Admin Console, or with Claude Desktop before 18.35363.0.